# Decision guide: choosing `egress.mode` for self-hosted Claude Managed Agents sandboxes

On Kubernetes, each self-hosted Claude Managed Agents session runs its shell and file tools in a sandbox pod. The `egress.mode` value in `cma-values.yaml`, the values file of the `cma-sandboxes` Helm chart, controls what those pods can reach. A prompt injection can make an agent send data to any address within its sandbox's reach, so pick the narrowest mode in which the agent's commands still work.

**Do commands need a network at all?** If not, use `closed`, the default. Sandboxes reach your servers and the dispatcher (the component that assigns sandbox pods to sessions), and they get no DNS server. `pip install` fails, and so does `curl` to a website.

**Do they need only a known set of hosts?** Choose `gateway`. Sandboxes reach your servers, the dispatcher, and, by way of the egress gateway, the hosts on your list. List only what commands require, because sandbox code can send data to any listed host that accepts uploads, a Git host for example. Omit `api.anthropic.com`. The sandboxes have no need for it, and code carrying its own Developer API key could send data out through it.

**Do they need the whole internet?** That's `publicInternet`, which adds a DNS server and the public internet to your servers and the dispatcher. Reserve it for agents that handle neither sensitive data nor untrusted content.

Model calls and MCP server connections don't force a wider mode. Your server makes them, so they work under all three modes. They also remain a route through which an agent can send data.

Decide before real sessions run. A change to or from `closed` or `gateway` stops existing sandboxes from working, and replacing them deletes their `/workspace` files.